`propagation.TraceContext{}` is the propagator to register when a Go application traces Claude API calls made with the Anthropic SDK. A propagator puts trace context into request headers. It needs explicit registration, because OpenTelemetry for Go starts with none:

```go
otel.SetTextMapPropagator(propagation.TraceContext{})
```

If this line is absent, the Anthropic Go SDK omits the `traceparent` header from its requests, and spans from the Claude API have no way to join the application's trace.